Noor, a backend developer whose Claude Code is limited to writing inside her project, asks Claude to add a rule to `.claude/settings.json`. The edit is refused although the file sits in the repository, while Claude keeps saving plans without trouble.

Both results come from `permissions.blockWritesOutsideWorkingDirectories` (Claude Code v2.1.314 or later). Under this block, some of Claude Code's own files remain writable, including plan files, the scratchpad, the `tmp` directory of a background session, and `.md` files in the project's auto memory.

Claude Code settings files get stricter treatment. Writes to them are refused even inside the working directories, because a settings file could lift the block. Adding more working directories makes no difference to that refusal. Noor needs to open the settings file and make the edit herself.